Why would an agent for a wedding-invitation builder need two GitHub secrets? The developer wiring it up wants finished pull requests and wonders whether one of the secrets is redundant.

Both are used, because in Claude Managed Agents each one authenticates a different path. The `authorization_token` on the `github_repository` resource is the repo clone token, and it authenticates `git push` through Anthropic's git proxy. The GitHub MCP OAuth credential lives in a vault, which the session attaches through `vault_ids`, and it authenticates MCP tools such as `create_pull_request`. In the TypeScript SDK they appear in separate fields:

```ts
const session = await client.beta.sessions.create({
  agent: agent.id,
  environment_id: envId,
  vault_ids: [vaultId], // GitHub MCP OAuth credential
  resources: [
    {
      type: 'github_repository',
      url: 'https://github.com/owner/repo',
      authorization_token: process.env.GITHUB_TOKEN, // repo clone token
    },
  ],
});
```

Pushing the branch uses the token, and opening the pull request uses the vault.